Directors, editors, and product managers are the roles that artists, writers, and engineers will be promoted into as AI spreads, according to one prediction, which rejects the idea that AI will leave them "unemployed." The forecast belongs to Sahil Lavingia, CEO of the digital-creator e-commerce platform Gumroad, and appears in Anthropic's case study on Gumroad's use of Claude.